**FAQ: who writes the summary when the Claude API compacts a conversation?**

Server-side compaction replaces older turns with a summary produced by the API. It comes in two kinds, threshold and on-demand. These answers concern models with preserved thinking (Claude Fable 5.2, Claude Mythos 5.2, Claude Fable 5.1, Claude Mythos 5.1, Opus 5.5+, Sonnet 5.5+ and Claude Haiku 5.5), where each `thinking` block is signed against the conversation that preceded it and is checked when replayed.

*Can I supply the summarization prompt?* Yes. Put it in compaction's `instructions` parameter.

*Will the summarizer see the model's earlier reasoning?* That depends on the kind. A threshold compaction given custom `instructions` works without the earlier thinking. The on-demand summarizer reads it every time.

*Can a different model write the summary?* With threshold compaction, no: the model named in the request writes it. An on-demand compaction request may name another supported model. Choose carefully if turns are being kept, since their thinking remains valid only when each compaction request made after that thinking was produced ran on a preserved-thinking model. A single compaction on a model without the feature breaks that condition.

*How do I get on-demand compaction?* It is a beta, `compact-2026-09-04`. It supplies an append-only form, meaning nothing already sent is rewritten, for background compaction and for keep-tail compaction (a summary plus recent turns kept verbatim). Support varies by model and platform, so confirm it for your deployment before building on it.

*May I compact at any moment?* Not during a tool round. If an assistant turn contains a `tool_use` that has not yet received its `tool_result`, that turn has to return to the API with its thinking untouched. Complete the round, then compact.